**What goes in a running result's `content`**

A running result is the `tool_result` with `"status": "running"` that makes a custom tool call async in the Claude API, on models that support async tools. Its `content` should state that the work is still running and include whatever identifies the work, such as a job ID:

```json
{
  "type": "tool_result",
  "tool_use_id": "toolu_01",
  "content": "Started job 12. The tests are still running.",
  "status": "running"
}
```

Claude needs the ID if another of your tools accepts one, for example to cancel the work. When several calls run at once, repeat the ID in each late result (output sent later), which can help Claude match output to its call.